**Turning a CSV or a process question into a visual with Claude**

After a user uploads a CSV file to Claude on web or desktop, Claude can render the data as an explorable chart inside the chat. Asking how a process works might likewise bring back a flowchart. In both cases Claude creates the diagram, chart or interactive element from scratch because it explains the subject better than text would. The feature behind this is called custom visuals. It is a beta feature of the Claude apps, and web and desktop are the only platforms that offer it.